`science` is the product value for Claude Science in the Claude API's Get Cost By Dimension endpoint (`GET /v1/organizations/analytics/cost`), which is in beta. It appears in `group.product` when product is in `group_by[]`. The row may not hold all related spend: use of the Claude Science plugin in chat and Cowork can be reported under `chat`, `cowork`, or `chat_cowork_unified` (Chat and Cowork unified, Cowork's features inside claude.ai chat) instead.